**Q: Claude's comps analysis Skill gave me a clean-looking spreadsheet. Since a purpose-built Skill made it, can I forward it as is?**

Check it first. Output from a Claude for Financial Services Skill (research preview, waitlist access) is a first draft, and it deserves the review you would give a new analyst's work.

For a comps analysis, trace two or three of the multiples back to the underlying fundamentals. Then read the peer selection rationale against the set of peers you would have chosen yourself.

Expect to adjust the first pass. Swapping out a peer or setting an assumption differently is normal, because the Skill produces the draft and the judgment stays with you. If a number doesn't tie out, point it out and ask Claude to revise.